**Migration walkthrough: from resending history to the Python thread helper**

Suppose a Python trip-planning assistant appends each message to a list and sends the whole list to the Claude Messages API every turn. Each request uploads the entire conversation again, and the API validates and tokenizes all of it again. Message threads, a beta feature, confine most of that work to the new turn. Requests shrink, and time to first token stays lower and steadier as the conversation grows. Long agent loops gain the most.

The SDK thread helper is an object that builds each thread request for you.

**Step 1: construct the helper** with the fields of a Messages request. Nothing is sent yet.

```python
client = anthropic.Anthropic()

thread = client.beta.messages.thread(
    model="claude-opus-5-6",
    max_tokens=1024,
    cache_control={"type": "ephemeral"},
    system="You help plan weekend trips.",
)
```

**Step 2: send one turn per call** and read the `text` blocks.

```python
thread.send({"role": "user", "content": "I have two days in Lisbon."})
response = thread.send({"role": "user", "content": "Plan the first morning."})

for block in response.content:
    if block.type == "text":
        print(block.text)
```

The first `send` creates the thread and the second continues it. The helper also adds the beta header and replays the full conversation when the thread can't be continued.

**Step 3: decide on caching.** The `cache_control` argument is optional and asks for prompt caching on every turn. If you drop it, later turns remain small, but nothing is cached unless you place cache breakpoints yourself.

**Step 4: decide on persistence.** The helper's copy of the conversation exists only in memory while the object exists. Save your own copy if the conversation has to outlive the process.